**No errors in the logs. Can earlier reasoning still go missing?**

*I assumed the API would complain if it couldn't use the thinking blocks I send back. Wrong?*

Wrong in two cases on Claude Fable 5.2 and Claude Mythos 5.2. Thinking blocks hold the model's reasoning from earlier turns.

The first case is a model change. Some switches, such as going back to Claude Fable 5.1, drop the conversation's reasoning without an error. Check which switches keep the reasoning before you move a conversation to or from either 5.2 model.

The second is an account change. These models' thinking blocks work only in the account that produced them or in an account linked to it. If any other account sends one, the API drops the block before the model receives it, and the request still succeeds.